While tidying access, a systems administrator at an architecture firm finds a new bot listed in the default workspace, although nobody remembers adding it. He plans to write a cleanup step that deletes the entry.

That entry cannot be deleted. In the Claude API, every service account has an implicit default-workspace membership when no explicit membership exists. Implicit memberships have the role `workspace_user` and cannot be removed.

The marker is the `implicit` field of the `BetaServiceAccountWorkspaceMember` object, which the beta Add Workspace To Service Account method (`POST /v1/organizations/service_accounts/{service_account_id}/workspaces`) returns. It is `true` for this implicit membership. Since the field is boolean or null, his cleanup logic should test for `true` specifically and skip those records instead of trying to remove them.